Claude Duet, a research preview of Claude for invited Pro, Max, and Ultra users, takes everyday requests in plain language. Three examples show the range:

- "Clear out anything in my inbox that I don't need to read."
- "Check Stripe for unpaid invoices and draft reminder emails for me to approve."
- "Pull together a brief on this company before my 2 pm meeting."

It does such work in the apps you have connected, and it is designed to ask before deleting anything or sending a message.